**An administrator's logbook: one afternoon with the Claude Admin API in Python**

*13:10.* Signed in earlier with `ant auth login --profile admin --admin`, after `ant profile list` showed the asterisk on `default`. Exported the `org:admin` access token to `ANTHROPIC_AUTH_TOKEN`.

*13:20.* Caught a mistake before running anything. `ANTHROPIC_API_KEY` was still set, and as long as it is, the SDK's default client and the `ant` CLI use the key and ignore the token. Ran `unset ANTHROPIC_API_KEY`. From now on, every call from this shell carries the exported token, whichever profile is active.

*13:25.* Checked the setup against the organization info endpoint. The client takes no arguments because it reads the token from the environment:

```python
import anthropic

client = anthropic.Anthropic()

organization = client.organization.retrieve()

print(f"id: {organization.id}")
print(f"name: {organization.name}")
```

*Later.* The same script began to return 401. The token in `ANTHROPIC_AUTH_TOKEN` is short-lived and nothing refreshes the variable. The first remedy is to export again, which fetches a new token when the old one has expired:

```bash
export ANTHROPIC_AUTH_TOKEN=$(ant auth print-credentials \
  --profile admin --access-token)
```

That fixed it. Had the 401s continued, the next step was to repeat the same `ant auth login` command and then run the export once more.

*End of day.* The login had made `admin` the active profile, so I ran `ant profile activate default` to restore the one from before. A colleague whose only profile is `admin` has nothing to switch to. Her command is `ant auth logout --all`, which revokes the tokens on the server and clears out all profiles and credentials.